**An outside contributor forked our repo and sent a PR. My Claude Code review task never ran, and there's no failed run listed either. Is it broken?**

It's behaving as designed. A GitHub trigger on a Claude Code cloud scheduled task (formerly a routine, in research preview) does not start sessions for pull requests that come from forks. The event is skipped.

That also explains the missing entry. The **History** list on the task's detail page doesn't show events skipped because the PR came from a fork, so you won't see an **Error** row or any other trace of it there. When a pull request produces no run, look at the PR itself on GitHub to see whether its branch lives in a fork.